An office manager at a small architecture firm has been asked to write down what a new Claude add-on contains before the team starts using it with their Folder files. He wants a plain inventory: what it connects to and what parts come with it.

The Folder plugin's listing in the Claude Marketplace gives that inventory under "What's included". There is one connector, named Folder, which connects to `mcp.folder.dev`. Alongside it come six skills, each covering one kind of task:

- `folder-artifacts`, for publishing pages that Claude wrote
- `folder-files`, for finding, reading, saving and editing files
- `folder-onboarding`, for starting with Folder
- `folder-selling`, for selling or giving away files and folders
- `folder-sharing`, for sharing by link
- `folder-websites`, for putting a folder online as a website

His note therefore has seven lines: one connector address and six skill names.